The fields `list_cost`, `active_seconds`, `usage` and `budget` in Claude Managed Agents (beta) are spelled differently in some SDK languages:

| Field | Java, PHP | C#, Go |
| --- | --- | --- |
| `list_cost` | `listCost` | `ListCost` |
| `active_seconds` | `activeSeconds` | `ActiveSeconds` |

The C# and Go SDKs also capitalize the two containing objects, writing `usage` as `Usage` and `budget` as `Budget`. Here `list_cost` is cumulative consumption priced at public list rates, and `active_seconds` is active time, both found on a session's usage and on each thread's usage.